**The `webhook-id` header and the body's `request_id` look identical in my Inference hooks traffic. Coincidence? Also, what's `tenant_id`?**

They match by design. In an Inference hooks frame, which is one request from Anthropic to your AI security server, `request_id` equals the `webhook-id` header. It is an opaque identifier for correlation, and it is per frame, so it identifies that single frame and not a whole conversation.

`tenant_id` identifies the organization the request belongs to. It is opaque as well, and its type is string or null, so your parser has to accept a null there. Treat both values as labels to store and compare, not as strings with meaning inside them. Inference hooks are offered only to Claude Enterprise organizations.